A freight company's warehouse inventory tool answers only on the corporate network. An engineer wants an agent to check stock levels there and has started sketching a relay that would expose the tool to the outside.

With self-hosted Claude Managed Agents, that relay isn't needed. The self-hosted server connects to Model Context Protocol (MCP) servers, which supply agents with tools for other systems, from inside the company's own network. Agents can therefore use internal tools without an MCP tunnel. The host still has to be on the server's allowlist, and a hostname resolving only to private addresses needs to be allowed as private too.

The engineer first needs access to the self-hosted product, which is requested through the company's Anthropic account team. If colleagues already belong to a Claude Console organization with access and the engineer is a member, signing in and switching to that organization is the route.